**Q: I'd like to hand-write a Claude Code mod in TypeScript. I assume I have to install Node.js and set up a bundler to compile it first?**

No, you can skip all of that. Claude Code loads `.js` and `.ts` files directly, so writing a mod yourself requires no Node.js, no bundler and no build step.

A mod is a Claude Code plugin whose entry file, the hooks module, holds functions that Claude Code calls when events happen. You save that file as JavaScript or TypeScript and Claude Code loads it as written. Do make sure that you are on Claude Code v2.1.287 or later, which `claude --version` in your shell will confirm.